Two checks keep an authorization server's access token away from the server's own token endpoint in Claude Tag's federated agent access: one when an admin connects the server, and another on each request Claude makes. Both apply the same rule. Allowed hosts may cover the token endpoint's host only when the connection also names the paths Claude may call. In the connect dialog, that list of paths is **Allowed API paths**, and without it the dialog won't take hosts that cover the endpoint.